Does TikTok actually hear about the sales and leads an ad account is optimising for? Answering that means looking at every key event that the TikTok Pixel and the Events API receive, at deduplication by event ID, and at the click ID, among other checks. In the Claude marketplace plugin TikTok Ads Skills by PaidSync.ai, the skill listed for this job is tiktok-pixel-events-check.